**Q: Hi! I'm new to the html-plan plugin, and I'd like my plan to show the folder layout so reviewers can see what's being added and what's being touched. What should I use?**

The block for that is `doc-tree`, which shows which files exist as an indented file tree written in text. Start a line with `+` for something new or `~` for something changed, and put a note after `#`:

```html
<doc-tree caption="One new folder.">
<script type="text/plain">
server/src/
  + scheduled/     # all new
  ~ mail/send.ts   # called, not changed
</script>
</doc-tree>
```

The blocks reference of the html-plan skill (in the anthropics/claude-plugins-community repository) counts `doc-tree` among the extra runtime blocks, to be used only when none of the main blocks fits.